Mid-conversation system messages let a developer pass instructions to Claude after a conversation is already under way. In tool use on the Claude API, they serve as an alternative to placing directions in `tool_result` content, where Claude is trained to treat instructions as potentially untrusted third-party content. The feature is available only on supported models. When the model in use lacks support, send the instructions in a `user` turn after the `tool_result` block.